**Q: Back at launch, how did people switch on the analysis tool in Claude.ai? Where was the setting?**

At its launch on October 24, 2024, the analysis tool was a feature preview, and Anthropic's instructions were short. Users logged into Claude.ai to turn the preview on. To manage all feature previews, they clicked on their name in the bottom left corner. Once enabled, the tool let Claude write and run JavaScript code for data analysis. Those steps describe Claude.ai as of October 2024; Anthropic's update of November 5, 2025 said the analysis tool was being replaced by more powerful code execution capabilities.